Nobody on the two-person team behind a genealogy research tool has set up usage reporting. They still want to know whether their letter-translation feature and their family-tree chat both pass the customer label through to Claude.

A two-request test answers this for Claude API user profiles, which attribute requests to end customers through the `anthropic-user-profile-id` header. On each code path, the team sends one request with a malformed ID, such as `not-a-profile`, and the same request with a real `uprof_` ID.

If the first returns a `400` and the second succeeds, the API reads the ID on that path. If the malformed one succeeds, the API doesn't read it there; a missed code path or a proxy that drops the header can cause this. Each feature needs its own pair of requests.

For an overall figure, their Anthropic account team can confirm what share of end-customer requests carry an ID.